A California candidate who studied law in another state is working through an Evidence question the night before a practice test. She knows California's rule differs from the federal one and wants to be sure the version she memorizes is right.

The `bar-prep-questions` skill, part of the law-student plugin in Anthropic's claude-for-legal GitHub repository, acknowledges that it doesn't know every state's idiosyncrasies with confidence. When her jurisdiction has a known divergence but Claude isn't sure of the specific current rule, it is told not to invent one and to flag the point instead:

```
[UNCERTAIN: CA's exact rule here — verify against CA-specific prep materials (e.g., your prep course's California supplement, the California Bar's released essay graded answers)]
```

The skill's reasoning is that a wrong California rule stated confidently costs more than a flagged uncertainty. She checks the point in her California supplement.